**Q: I'm curious about turning points at startups. What shifted for Gamma, the presentation company, in 2022?**

Image generators and large language models became widely available that year, and this put Gamma's team on a new path. In Anthropic's customer story, co-founder Jon Noronha describes the company's position at the time: "We were in between product-market fit." Product-market fit means having a product that satisfies real demand. Noronha explained, "People liked our product, there was clearly promise, but it was missing that really strong hook that gave people a reason to abandon something they were really familiar with to use it." Generative AI became that hook for Gamma.